**Unchanged traffic, routed to Claude**

Requests and responses that travel through unmodified and get routed to a Claude model: that is what Anthropic asks of any intermediary in front of auto mode once February 16, 2027 arrives. On that date client-side safety checks stop working and auto mode depends on server-side ones. The requirement, stated in a deprecation notice of December 18, 2026, falls on anyone who uses an LLM gateway or proxy, and the check should be made before the deadline.